**`/home/node/.mcp-inspector`**

`/home/node/.mcp-inspector` is the directory where the MCP Inspector Docker container holds its server list, OAuth state and secrets. It sits in the container's writable layer, so `--rm` discards it and each run starts empty. Mounting a volume at that path keeps the data:

```bash
docker run --rm -p 127.0.0.1:6274:6274 \
  -v mcp-inspector-data:/home/node/.mcp-inspector \
  ghcr.io/modelcontextprotocol/inspector
```

The mount has a side effect: it turns on file storage of secrets, and the file is plaintext unless the Inspector is given a key.